Sending requests to a self-hosted Claude Managed Agents server works differently depending on the client. With raw HTTP, such as cURL, you rewrite the URL yourself, swapping `https://api.anthropic.com` for `$ANTHROPIC_BASE_URL`. With the Python SDK's plain `Anthropic()` constructor or the `ant` CLI, the environment does the redirecting, so this command lists the agents on your server unchanged:

```bash
ant beta:agents list
```

Those clients take the server's address from `ANTHROPIC_BASE_URL` and its API key from `ANTHROPIC_API_KEY`.